A payment-integrity lead asked Claude to suggest new fraud-screening rules after a sweep, and now she needs to know where the suggestions end up so she can share them with her investigators.

The fraud-detection skill in Anthropic's anthropics/healthcare repository answers this in PROPOSE-DETECTORS.md. After the propose-detectors workflow runs, the document tells Claude to write what the workflow returns to a specific file and to surface it to the user:

```
$FRAUD_OUT_DIR/proposed-detectors.md
```

`$FRAUD_OUT_DIR` is the same output directory that holds the sweep's `referrals.final.json`, so the proposals sit next to the referrals from the same run. The file covers both kinds of proposal, deterministic detectors and adjudicate-time checks. Since Claude is also told to surface the result, the lead is meant to be shown the proposals as well as having the saved file to pass along.